**Packages installed by the Claude Cookbook LlamaIndex RAG notebook**

`llama-index`, `llama-index-llms-anthropic` and `llama-index-embeddings-huggingface` are the three Python packages that the Claude Cookbook notebook "RAG pipeline with LlamaIndex" (March 1, 2024) installs before building its retrieval-augmented generation (RAG) pipeline. The notebook later imports from `llama_index.core`, uses an Anthropic LLM class to reach Claude, and uses a Hugging Face embedding class. Installation is done with the notebook `%pip` command, one line per package:

```python
%pip install llama-index
%pip install llama-index-llms-anthropic
%pip install llama-index-embeddings-huggingface
```